A fitness-coaching app has two screens for its agent's saved notes: an index of all notes, and a detail page showing one note's text. The index needs no text, while a separate export job needs the text of everything it lists.

In Claude Managed Agents (beta), each note is a memory, a text document inside a memory store. Memory list endpoints accept a `view` parameter, either `"basic"` or `"full"`, which controls whether `content` is populated. The index calls `GET /v1/memory_stores/{memory_store_id}/memories` with `view: "basic"`, and the export job calls it with `view: "full"` to receive the text.

The detail page uses GetMemory:

```
GET /v1/memory_stores/{memory_store_id}/memories/{memory_id}
anthropic-beta: agent-memory-2026-07-22
```

Retrieving one memory defaults to `view="full"`, so its `content` comes back without setting `view`.